About 20% of calls were automated when customers took up AI-powered self-service options built on Claude in Amazon Bedrock, as reported in a Claude customer case study. The same result appears among that study's headline figures, worded as a 20% increase in customer support call automation. The company behind the number is Humach, the customer experience provider whose name means "humans + machines."